Span events in Claude Managed Agents (beta) are observability markers: they wrap activity so that its timing and usage can be tracked. Two of them surround each model inference call. `span.model_request_start` indicates that the call has begun, and `span.model_request_end` indicates that it has completed. The end event carries token counts in `model_usage`, a field named `modelUsage` in the Java and PHP SDKs and `ModelUsage` in the C# and Go SDKs.